# Worked example: which Claude Code variable wins?

A developer on Claude Code v2.1.299 launches a session from this shell:

```bash
export CLAUDE_CODE_SUBAGENT_MODEL="haiku"
export CLAUDE_CODE_SUBAGENT_PROMPT_CACHE_TTL="1h"
export CLAUDE_CODE_STRICT_INLINE_SHELL_RM_PROMPT=1
export CLAUDE_CODE_DISABLE_INLINE_SHELL_RM_PROMPT=1
claude
```

*A subagent has no `model` field, and Claude passes no model when spawning it.* It runs on `haiku`. `CLAUDE_CODE_SUBAGENT_MODEL`, which takes an alias or a full model name, is the default for subagents, agent team teammates and workflow agents with no other assignment. Exporting `inherit` instead would equal not setting it.

*A second subagent's definition sets `model` to `inherit`.* The definition wins. A definition's `model` field, `inherit` included, outranks the variable, and so does a model that Claude passes at spawn time. Before v2.1.251 the variable overrode both. Adding `CLAUDE_CODE_SUBAGENT_MODEL_FORCE=1` (v2.1.257 or later) changes this order by forcing one model onto subagents, teammates and workflow agents.

*A settings file also has `subagentPromptCacheTtl`.* The environment variable takes precedence over that setting and over `ENABLE_PROMPT_CACHING_1H`, so subagent, workflow and background requests use a one-hour prompt cache lifetime, whose cache writes the API bills at a higher rate. Its only other accepted value is `5m`, and it needs v2.1.242 or later. `FORCE_PROMPT_CACHING_5M` would override it.

*Claude runs a `-c` script that Claude Code can't check.* The strict variable does nothing here, because `CLAUDE_CODE_DISABLE_INLINE_SHELL_RM_PROMPT` is `1`. Without that line it would flag more such scripts, even those naming neither `rm` nor `rmdir`. It requires v2.1.299 or later and is correctly placed in the launching environment, not a settings `env` block.